**Zoom projects that suit GraphQL rather than REST**

A mobile app that has to watch its bandwidth, a client that wants several related queries answered in one request, and code that needs only certain fields from complex nested data all point the same way. So does work on interconnected user, meeting and webinar data, and so does prototyping or exploring the API. For each of these cases, the partner-built Zoom plugin in Anthropic's knowledge-work-plugins repository advises in its GraphQL reference using the Zoom GraphQL API, which is still in beta, over REST.